`classic-scopes.md` is a reference file in the OAuth skill of the Zoom plugin, which lives at `partner-built/zoom-plugin` in the anthropics/knowledge-work-plugins GitHub repository. The file lists Zoom's classic OAuth scopes, the named permissions a Zoom app requests, along with the APIs associated with each one. It credits https://developers.zoom.us/docs/integrations/oauth-scopes/ as its origin. Scopes are grouped by product area, and the Zoom IQ group contains, among others, the `iq_conversation`, `iq_deal`, `iq_playlist` and `iq_team` scopes.